**Where the ip-legal cease-desist skill writes its letter**

The cease-desist skill belongs to the ip-legal plugin in Anthropic's claude-for-legal GitHub repository. In send mode, started with `/ip-legal:cease-desist --send`, it tells Claude to produce the cease-and-desist letter as a Word file using the `docx` skill. The file goes to the matter folder, or to a shorter path when the work is at practice level:

```
<matter-folder>/cease-desist/<slug>/draft-v<N>.docx
cease-desist/<slug>/draft-v<N>.docx
```

The work-product header is stripped from the outgoing letter.